Unpausing an agent on a self-hosted Claude Managed Agents server lifts the block on new work, but it doesn't rewind the effects of the pause. The pause ended the sandboxes of the agent's sessions, and unpausing doesn't bring back their processes, their logs, or their files outside a `/workspace` volume. This holds for sessions that were idle at the time as much as for sessions that were busy. It also holds for the sandboxes of coordinators' sessions in which the paused agent was running a command.